Complexity limits apply to Claude structured outputs requests. When a request hits them or returns `Schema is too complex for compilation.`, try three strategies in this order:

1. Mark only critical tools as strict (`strict: true`), namely those where schema violations cause real problems. Simpler tools can rely on Claude's natural adherence.
2. Flatten nested structures where possible, since deeply nested objects with optional fields compound the complexity.
3. Split many strict tools across separate requests or subagents.

Reducing optional parameters is an additional step on Claude 5.5 and earlier models. For persistent issues with a valid schema, contact support with the schema definition.